A junior developer finds two Zoom Contact Center documentation pages that start the service in different ways. One passes a short string and the other passes an object, and she can't tell which to copy.

The samples validation in the contact-center skill of the partner-built Zoom plugin for Claude lists this mismatch among its contradictions and drift signals. Some docs show a simplified signature:

```
service.init("EntryId")
```

Current references emphasize item-based initialization, in which the service is initialized with an item. The lifecycle patterns that the plugin confirmed follow the item form: Android calls the service's `init` with a `ZoomCCItem`, and iOS initializes the service with an item. The developer should write item-based initialization and read the string version as a simplification found in some docs.